**Database role permissions for Claude apps gateway**

Claude apps gateway runs its own schema migrations each time it boots, bringing its PostgreSQL tables to the layout it expects. The database role handed to the gateway must therefore be able to create and alter tables. That role is the one used in the `postgres_url` value under `store` in `gateway.yaml`, the configuration file for this self-hosted Claude Code gateway.